**The `Trust <folder>? [y/N]` question in `claude ultrareview`**

`Trust <folder>? [y/N]` is the question Claude Code's `claude ultrareview` asks in an untrusted folder. Left unanswered for 5 minutes, it produces `No answer in time.` followed by `Error: Workspace not trusted`. Declining it, for example by answering `n` or pressing Enter, produces `Ultrareview did not start: <folder> is not trusted`. Either way no review starts and the exit code is 1. Run `claude ultrareview` again and answer `y` to start the review.